**Q: Can I keep my hooks in a Set? TypeScript Agent SDK.**

No, not from version 0.3.327 onward. That release of the Claude Agent SDK for TypeScript made a breaking change that required arrays in two places in the hook options. One is the value given for a hook event, such as `PreToolUse`. The other is the `hooks` field of each matcher. A Set, a generator, a plain object, `true` or a number in either place began to be refused. If your code collects hooks in a Set or yields them from a generator, turn the collection into an array before passing it in. Check both levels, since an array for the event's value doesn't make up for a Set in a matcher's `hooks`.